The `read:compliance_activities` scope is the permission behind the Compliance API Activity Feed, an organization's record of activity events. Any key granted this scope can call the feed's endpoint:

```
GET /v1/compliance/activities
```

The scope is the deciding factor here, not the key type. Most other Compliance API endpoints are stricter and need a Compliance Access Key with their own relevant scope.